The `> LIMITED DATA` note is a flag that the litigation-legal plugin's `cold-start-interview` skill (anthropics/claude-for-legal) places at the top of the practice profile, under the written-on date, when fewer than 10 seed documents (example files the user shares) were provided across the interview. Its text reads: "This practice profile was written from [N] seed documents and interview answers. Downstream skills will operate but outputs will be thinner until more exemplars are added. Re-run `/cold-start-interview --redo` after collecting more templates to sharpen calibration."